A Skill's `description` has a double job in Agent Skills. It should say what the Skill does, and it should say when to use the Skill. The field is required in the YAML frontmatter of `SKILL.md`, where it must be non-empty, free of XML tags and no longer than 1,024 characters. Claude relies on this text when picking the right Skill from what could be 100 or more, so both the capability and the occasions for using it belong there.